A hands-free storytelling app speaks each sentence aloud as soon as it streams in. Spoken words can't be taken back, so the developer hesitates to let a second model take over after a refusal.

Server-side fallback, in beta on the Claude API with the header `server-side-fallback-2026-07-01`, suits this design. The retry happens on the stream that is already open, and nothing delivered so far is withdrawn. When the refusal comes partway through, the open block is closed, a `fallback` block marks the handover, and the fallback model carries on.

The speech pipeline should treat that marker as silent. It consists of a `content_block_start` and a `content_block_stop` with no deltas between them, so there is nothing to read out or wait for. One limit matters if the app later adds a schema to its requests: such a request might get no fallback at this point.